# Questions and answers: connection and authorization problems in the MCP Inspector web client

**A server replied `403 insufficient_scope`. Can I see the error itself?**
Yes. The **Insufficient-scope response** option in the server's OAuth Settings chooses between triggering step-up authorization and surfacing the error.

**My authorization server publishes an issuer that doesn't match. Should I turn validation off?**
Enable **Skip issuer metadata validation** only if the authorization server is trusted and known to publish a non-matching issuer. Microsoft Entra ID's multi-tenant endpoints are such a case.

**Can a connection avoid the interactive login?**
Select **Enterprise-managed authorization** in the server's OAuth Settings. The connection then goes through the enterprise identity provider (IdP) set up in Client Settings. You also get fields for a **Resource AS Client Private Key** and a **Resource AS Expected Issuer** to pin.

**How do I restart authorization from scratch?**
Servers with stored OAuth credentials offer **Clear OAuth**, as an icon in the header right of the disconnect button and as a button on the server's card, connected or not. After you confirm, the tokens and client registration are deleted, any live session ends, and the grant is revoked unless **Revoke tokens on clear** is off. The next connect authorizes afresh. **Clear stored OAuth state** in OAuth Settings also removes tokens and registration.

**Active Sessions opened with "Browser connection limit reached". Is that an OAuth fault?**
No. Open Inspector tabs have exhausted the browser's connection pool, so requests are being queued, not failed. The tab can't operate properly until another Inspector tab is closed, and the warning clears when the queued request completes.